**I'm new to function calling with Claude. I already have ordinary Python functions. Must I write out a schema for each one by hand?**

No. The Anthropic Python SDK supports tool use, which is another name for function calling, and includes helpers for defining tools as pure Python functions. Put the `@beta_tool` decorator on a function, and it generates the tool schema from the signature and the docstring:

```python
import json
from anthropic import Anthropic, beta_tool

client = Anthropic()


@beta_tool
def get_weather(location: str) -> str:
    """Get the weather for a given location.

    Args:
        location: The city and state, for example, San Francisco, CA
    Returns:
        A JSON-encoded string with the location, temperature, and weather condition.
    """
    return json.dumps(
        {"location": location, "temperature": "68°F", "condition": "Sunny"}
    )
```

Here the signature types `location` as `str`, and the docstring's `Args:` section describes it.